Claude for Small Business, Anthropic's plugin for small business owners, gained 27 new integrations in an update announced on the claude.com changelog. The integrations connect Claude to tools that owners already use. Six of them are named in the announcement: Shopify, Xero, Gusto, Square, Stripe, and Zapier. These six are examples drawn from the larger group of 27, not the complete list.